https://platform.claude.com/spending/spend-limits leads to the Claude Console's Spend limits page. An organization goes there to check its Claude API spend limits, meaning the maximum monthly cost for API usage. Per-minute request and token maximums are a different kind of limit and have their own Console page, named Rate limits, at https://platform.claude.com/spending/rate-limits.